**Questions and Answers: Leave, Status and Roster Changes in payroll-prep**

*What does the skill check when someone is on leave?*
The payroll-prep skill in Anthropic's Small Business plugin has Claude compare active employees with the last run. For leave, it confirms paid or unpaid status and whether paid time off (PTO) is being drawn.

*And for hires and departures?*
A mid-period hire needs a confirmed start date and exclusion of earlier hours. A termination needs the final date, any unused PTO payout owed, and whether state rules time the final check differently.

*How is leave read from Gusto?*
`list_time_off_requests`, with the period and `status: approved`, supplies it. Approved days are paid as PTO or sick instead of as worked, and a pending request is a flag. Notes are withheld by the tool, and Claude is told not to ask for them.

*Where do Gusto balances and history come from?*
The over-balance check draws on `get_time_off_balances`, which reports available, accrued, used and pending time per policy. Without the time-off-policies scope, policy names are unavailable and matching uses the policy uuid. `list_employees` and its compensations provide roster, rates and classifications, while `list_payrolls` and `get_payroll` give per-person totals from the last processed run.

*What is the QuickBooks Payroll equivalent?*
It stands on equal footing with Gusto. Claude pulls roster, pay type and rate with frequency, employment status, PTO policy balances, pay schedule and frequency, and the last completed run, whose detail shows gross pay, hours and whether hours were timesheet-sourced or manual.

*Is an "active" QuickBooks employee always included?*
No. The active flag and employment status are separate, and an active person can be not-on-payroll or on paid leave. Claude must also read every roster page and total from the rate that has hours against it.